**Q: I paused an RFQ halfway through last week. If I start a fresh chat with Claude for Manufacturing, it can pick that up again, right?**

Yes, in Claude Code and Cowork alike, whenever the artifact tools exist. The private `Open work: <company>` page carries three blocks between conversations. `## Dashboards` holds dashboard URLs, `## Open inquiries` has one line per paused RFQ, and `## Sourcing events` is the supplier tracker. The files those blocks point to are kept with them:

```
inquiries/<customer-slug>-<rfq_reference>.intake.txt
sourcing/<event-id>/<supplier-slug>.bid.txt
decision.txt
```

These are the paused intake forms, the bid records and the selection records. A new chat with no project and nothing attached picks up where the last one stopped. The page's readable view shows references and states, never a price.